**The Scalable Capital plugin for Claude: an overview**

Scalable Capital is a plugin listed in the Claude marketplace on claude.com. It connects Claude to Scalable Capital, and its listing names three purposes: exploring a Scalable Capital portfolio, researching securities and managing investments.

The connection depends on the account holder's permission. According to the listing, Agentic Investing is what links a person's Scalable account to Claude, and it does so once that person has authorised it. From then on, the listing says, Claude can view account information and place orders.

One part of the plugin is about looking at what is already there. A user can review eight kinds of information through it:

- Scalable portfolios
- holdings
- performance
- cash
- transactions
- Overnight Savings
- fixed-term accounts
- market information

A second part is about managing things. The listing names four items that a user can manage with the plugin: watchlists, price alerts, portfolio groups and savings plans.

The two lists use different verbs. Overnight Savings and fixed-term accounts appear among the things to review, while savings plans appear among the things to manage. Portfolios are on the review list, and portfolio groups are on the management list. Market information sits with the review items, and the watchlists and price alerts belong to the management items.